The key is saved, the packages are installed, and Imran, a QA tester learning to build with Claude, is looking at a terminal with no idea what to type to start the chatbot.

The MCP chatbot project (`cli_project.zip`) from the Claude Academy course "Claude with Google Cloud's Vertex AI" starts from `main.py`. Imran navigates to the project directory in the terminal and runs one of two commands:

```bash
# If using UV (recommended)
uv run main.py

# If using standard Python
python main.py
```

These commands assume that setup is complete, meaning that `ANTHROPIC_API_KEY` is in the `.env` file and dependencies were installed with UV or pip. A chat prompt should appear, where he can type messages to Claude in this command-line demonstration of an MCP client and MCP server.